**What the MCP Registry checks when a remote server is published**

An IT administrator at a university is choosing Model Context Protocol (MCP) servers for staff. Her shortcut is to assume that whoever published a listing has been confirmed as the operator of the web address inside it.

That assumption is wrong for the MCP Registry, which is in preview. At publish time, the Registry uses the publisher's authentication method to verify one thing: control of the namespace in the server `name`, such as the `com.example` part of `com.example/weather`. It does not verify control of the remote URL, the endpoint given under `remotes` in `server.json`.

Switching methods does not close the gap. Whether the publisher used GitHub, DNS or HTTP authentication, the URL's ownership is unchecked. The administrator treats a listing as evidence about the name only.